Nine models treat earlier reasoning as invalid once a conversation's system prompt or tool list changes: Claude Haiku 5.5, Claude Sonnet 5.5 and 5.6, Claude Opus 5.5 and 5.6, Claude Mythos 5.1 and 5.2, and Claude Fable 5.1 and 5.2. This matters for message threads (beta) on the Claude Messages API, where changing `system` or `tools` means starting over with a create request that resends the whole conversation. If that conversation still holds `thinking` or `redacted_thinking` blocks, a 400 is possible.